Whether a status begins with `Init:` tells you which log to open for a crashing new pod of a Helm-installed Claude Enterprise MCP tunnel. For `CrashLoopBackOff`, read two:

```bash
kubectl -n mcp-tunnel logs <pod> -c tunnel-client --previous
kubectl -n mcp-tunnel logs <pod> -c mcp-proxy --previous
```

With `Init:CrashLoopBackOff` or `Init:Error`, use `kubectl -n mcp-tunnel logs <pod> -c check`. Either way, fix the value named in the error and apply the change, except that a certificate error from `check` points to the causes of `tls handshake failed`. These commands assume the name `mcp-tunnel`, and release 3.0.0 or later for research preview tunnels.